`~~calendar` and `~~chat` are two placeholders in Anthropic's Operations plugin, from the knowledge-work-plugins repository, standing for the calendar and chat tools that a user connects. The included MCP server for `~~calendar` is Google Calendar, with Microsoft 365 as another option. For `~~chat`, the included server is Slack, and Microsoft Teams is listed as another option.